**Test plan: guarding a C# request builder for `claude-sonnet-5-6`**

The component under test builds Claude API requests with the Anthropic C# SDK and interprets the responses. Four checks cover the rules most likely to be broken by a later edit.

**Check 1: the input never ends with an assistant message.** A trailing `AssistantMessageParam` is a prefill. Sonnet 4.6+ (which includes `claude-sonnet-5-6`), Opus 4.6+, Fable 5/5.1/5.2, Mythos 5/5.1/5.2 and Claude Haiku 5.5 answer a prefilled request with a 400. Assert that callers who need a fixed format get structured outputs through `OutputConfig.Format`.

**Check 2: the fallback list holds only allowed names.** The builder uses server-side refusal fallback, a beta feature that hands a declined request to another model and is documented only for the Claude API and Claude Models on Google Cloud (Anthropic managed). In the array form, a `claude-sonnet-5-6` request is limited to `claude-sonnet-5-5` and `claude-sonnet-5`. Fail the test on any other ID.

**Check 3: the array form is written and flagged properly.** The compiler enforces half of this, since a bare `[...]` on the request does not build. The general shape is `Fallbacks = new([new("claude-opus-4-8")])`. For this model, the beta messages request reads:

```csharp
Model = "claude-sonnet-5-6",
Fallbacks = new([new("claude-sonnet-5-5")]),
Betas = ["server-side-fallback-2026-07-01"],
```

Assert that the beta string is present. It is identical to the one used by the `"default"` form.

**Check 4: refusals are reported.** Supply a refused response and confirm that this branch runs, printing the category value and the explanation:

```csharp
if (response.StopReason == "refusal" && response.StopDetails is { } details)
{
    Console.WriteLine($"{details.Category?.Raw()}: {details.Explanation}");
}
```

The `is { } details` pattern binds `StopDetails` only when it is non-null.